An `authentication` block of type `oidc_federation` makes an Anthropic profile, the named config file read by the Claude SDK and `ant` CLI, use Workload Identity Federation. It names the federation rule, the service account, and the file holding the identity provider's JWT:

```json
"authentication": {
  "type": "oidc_federation",
  "federation_rule_id": "fdrl_...",
  "service_account_id": "svac_...",
  "identity_token": {
    "source": "file",
    "path": "/var/run/secrets/anthropic.com/token"
  }
}
```

With `identity_token` omitted, the SDK reads `ANTHROPIC_IDENTITY_TOKEN_FILE` or `ANTHROPIC_IDENTITY_TOKEN` from the environment.